Claude's sign-up dialog box offers **Continue with Claude** to people who add your connector from the Connectors Directory or a chat suggestion. It belongs to signing in with Claude, a Claude Platform beta, and it stays off for your listing after a successful check on your test server. Two steps remain before users see it: test it with your listing, and ask Anthropic to turn it on.